**Whose prices are these, and are they current?**

A freelance travel writer is checking tour costs for a trip with stops in Europe and the Americas. She has been caught out before by outdated figures, so she asks where the numbers in the Civitatis plugin for Claude come from and how far its coverage reaches.

According to its Claude marketplace listing, the plugin is built on real-time inventory and pricing from Civitatis. By that account, the prices and the stock of bookable activities are the company's own current data.

The listing describes Civitatis as "one of the leading online marketplaces for tours and activities" and says it covers destinations across Europe, the Americas and beyond. Both of her regions are named. The description of the company's standing is the listing's own wording, so she attributes it that way in her notes.